**Q: Practically, how does the research text get from the markdown file into the Word report in the initiating-coverage workflow? Do I need to paste it over myself?**

No manual copy/paste is required. Phase B of report assembly (Task 5) in the initiating-coverage skill, in Anthropic's financial-services repository, handles it. Claude is instructed to open the Task 1 company research file with the Read tool:

```
[Company]_Research_Document_[Date].md
```

It identifies sections by their markdown headers, in the form `## Section Title`, then uses Claude's DOCX skill to convert each section to Word format and insert the actual chart image files from Task 4. This phase of copying Task 1 content and adding charts makes up 40-50% of the report.